# How to set up model settings for a support team's role in Claude Enterprise

Suppose a support team mostly summarizes tickets and writes first-draft emails. These steps show how a Claude Enterprise admin configures models for that team's role.

**1. Evaluate Claude Haiku for the workload.** Ticket summaries and draft emails are high-volume, low-complexity work. Anthropic advises admins to assess whether Haiku fits such workflows better, since it can significantly reduce consumption for them.

**2. Review the organization-wide configuration.** Settings that apply across the whole organization are under Organization settings > Models.

**3. Open the role.** Go to Organization settings > Roles, select the support role, and open the Models tab.

**4. Fill in the five settings on that tab:**

- model access, meaning which models the role can use
- an effort cap per model (optional), which limits how high an effort level members can select; effort level is how much thinking Claude applies to a response
- a role-level default model (optional), which could be Haiku if your evaluation supports it
- the default effort level
- the switch labeled "Always start with the default model and effort level"

**5. Note where the restrictions take effect.** Most Claude products enforce model access and effort limits, including web, desktop and mobile chat, Claude Cowork, and Claude Code CLI 2.1.199 or later. There are two caveats:

- A Claude Code CLI older than 2.1.199 continues to display restricted options, and a request using one is rejected.
- Claude in Chrome and Claude Security have no support for these restrictions yet, so don't count on the role's limits there.